**Is a 3% gap between cache strategies real?**

Probably not on this evidence: Anthropic saw up to 23% separate two Claude Sonnet 5.5 sessions in one run that should have matched. One used the 5-minute prompt cache alone. The other added keep-alive refreshes, which never fire when no turn is paused. With variation of that size and only three sessions per cell, a gap of a few percent in Anthropic's cache-cost averages does not count as a clear effect.